Code review on a parcel-tracking assistant for iOS 27 turns up a question. The server team opts in to pre-release Claude API behavior by adding a special header to requests, and a reviewer asks where the Swift app does the same.

Those are beta headers, and the app cannot send them through Claude for Foundation Models, the beta Swift package that connects Claude to Apple's Foundation Models framework. Apple's provider protocol has no representation for beta headers, so the package offers no setting for them. The one `headers` argument in the app's code serves another purpose, letting the team's own proxy authorize the caller:

```swift
ClaudeLanguageModel(
  name: .sonnet5,
  auth: .proxied(headers: ["X-App-Token": "..."]),
  baseURL: URL(string: "https://api.example.com/claude")!
)
```

The package is not a general-purpose Messages API client; direct access in another language comes from the Client SDKs.